A gardening advisor on Claude Fable 5.2 answers two questions about tomato blight without trouble and then returns a 400 error on the third. The developer has logged the request bodies but cannot tell what changed between them.

The check involved is preserved thinking. Each `thinking` block's `signature` records the top-level `system` prompt, the set of `tools` and every earlier message, and the API requires a match when the block is sent back. The `/claude-api preserved-thinking-migration` workflow ships a script for locating the mismatch: `shared/preserved-thinking-migration/prefix_diff.py`. It diffs consecutive request bodies only in the parts that the check compares, and it names each difference in the API's own vocabulary.

The script is dependency-free Python 3 and needs no credentials. Its path is relative to the skill's base directory, so prefix that directory and run it from the project directory, where relative capture paths resolve.